`ProxyAgent`, provided by `undici` 7, configures a proxy for the Anthropic TypeScript SDK on Node.js. Install the package, build the agent from the proxy URL, and pass it as `dispatcher` in `fetchOptions`. The version matters: on Node.js 22 and 24, the `ProxyAgent` in `undici` 8 doesn't work with the built-in `fetch`, which the SDK uses.

```bash
npm install undici@7
```

```typescript
import * as undici from "undici";

const proxyAgent = new undici.ProxyAgent("http://localhost:8888");
const client = new Anthropic({
  fetchOptions: {
    dispatcher: proxyAgent
  }
});
```